The `/debug-zoom` skill in the Zoom plugin for Claude has a five-step workflow, and its final three steps turn the diagnosis into action. Step 3 tells Claude to produce 2-4 plausible causes ranked by likelihood. Step 4 has it route to the most relevant deep references in the plugin's `skills/` directory. Step 5 asks for a short verification plan so that the user can confirm the fix to the Zoom integration.